For an organization that handles protected health information (PHI) and holds a Business Associate Agreement (BAA) with Anthropic, Claude has a dedicated setting at the organization level. That setting belongs to Claude Enterprise plans and is called the unified HIPAA configuration. Some organizations have an earlier HIPAA configuration in its place, one that is for Claude Code (local mode) and Cowork (local mode), where "(local mode)" means a local session rather than a cloud one.